**I saw that every YMCA South Australia employee saves 10–15 hours a week with Claude. Is that the claim?**

The figure is narrower than that. In Anthropic's case study, the 10–15 hours saved per week applies to key users at YMCA South Australia, not to all of its roughly 1,250 staff. Those savings came across analysis, document production and communications, and the time was redirected from production work to strategy and community impact. A separate result in the same case study concerns branded templates: producing one fell from 2–3 hours to 20 minutes with Claude.